**Transcripts and Safety Cases: delivery can change after an attach**

Transcripts and Safety Cases arrive in an organization's buckets under Enterprise Frontier Safeguards (EFS) on Claude Platform, and attaching a customer's bucket can affect whether they do. The effect isn't limited to the bucket being attached. It can reach the organization's other buckets, including the one that the organization holds for itself. During the beta, talk to your Anthropic account team before you attach a customer's bucket, and likewise before you register a customer's key.